**Q: We're rolling Claude Code out across many repos. What's the best way to get it to understand our code and our conventions?**

Invest in documentation written for Claude Code, in the form of CLAUDE.md files. A CLAUDE.md file helps Claude Code understand your codebase and coding standards, and organizations can deploy these files at multiple levels. You can create one in each of your repositories, and you can also deploy an organization-wide CLAUDE.md.

Creating the repository files is part of setting up shared configuration, one of the steps that follow choosing a deployment option and configuring access for your team. The other steps are having team members install Claude Code and authenticate with their credentials, and reviewing security settings to define what Claude Code can and cannot do.